`inferenceSessionLifetimeSec` sets the sign-in session lifetime in Claude Desktop's managed configuration. Its type is integer, and it was one of the keys added in v1.14271.0 (2026-06-18). Administrators use this name as the MDM (mobile device management) key when deploying through a plist or the registry. The JSON form, used for local-file or bootstrap remote configuration, is `inference.sessionLifetimeSec`, placed directly under the `inference` object.

```json
{
  "inference": {
    "sessionLifetimeSec": "<integer>"
  }
}
```